**`BetaManagedAgentsTextBlock.of("Hello Claude!")` in Java**

`BetaManagedAgentsTextBlock.of("Hello Claude!")` creates a beta Managed Agents text block from its text. The factory method is new in Claude Java SDK v3 (API version `2026-10-21`), where any class left with one required field after the one-value `type` became a constant gains a factory method that takes that field. The builder remains available, minus the old `.type(BetaManagedAgentsTextBlock.Type.TEXT)` call, which you delete:

```java
BetaManagedAgentsTextBlock block = BetaManagedAgentsTextBlock.builder()
    .text("Hello Claude!")
    .build();
```